**`allowed_hosts` in the road trip planner**

`allowed_hosts` appears in two places in the road trip planner quickstart (anthropics/claude-quickstarts): on the environment and on each vault credential. Both must list the vendor host, written as an exact host with no wildcards. Dropping either entry makes the calls to the vendor APIs, National Park Service and Windy, fail, and the two omissions fail in different ways.